**Q: My designer has the layout handled, and honestly I just need better words. Is there something in Email Design & Copy - Automations.app for text only?**

Pick `write-email-copy`. Within the Email Design & Copy - Automations.app plugin in the Claude marketplace, this is the skill to choose for cases such as copy-only work or editorial polish. It can write new text or rewrite what you have, and it covers subject lines, preheaders (the preview text next to a subject), headlines, body copy and calls to action. The writing follows the language and tone of a brand that you supply, so a rewritten headline or subject line is meant to sound like that brand.